**Claude Desktop tells me to "Change how you reach" my host's jump host. My config uses `ProxyCommand`. What has to change?**

Replace or rewrite `ProxyCommand` in your computer's `~/.ssh/config`. This applies when Claude Desktop shows `Change how you reach <host>’s jump host`, and when a jump host reached through a `ProxyCommand` asks for a password or code.

One option is to replace the `ProxyCommand` line with this one:

```text
ProxyJump <jump host>
```

The other is to keep `ProxyCommand` and write its command in this form:

```text
ssh -W %h:%p <jump host>
```

The rewritten command must use `ssh`, not its absolute path. Move any other option, such as `-i` or `-o`, into the jump host's own `Host` entry.